Developers running Claude on Amazon Bedrock or on Claude Models on Google Cloud (Google managed) get their inference region from the endpoint URL or the inference profile that the request uses. Because the region is already decided that way, the Messages API parameter that does this job on the first-party Claude API, `inference_geo`, is not applicable on either platform.